**I just wrote my first MCP server. Is there a way to try a tool by hand without writing client code?**

Yes, use the Tools tab of the MCP Inspector web client, which appears when your server has the `tools` capability. For a stdio server, launch the Inspector like this and open the URL it prints:

```bash
npx @modelcontextprotocol/inspector node build/index.js
```

Selecting a tool shows its description, its annotations and its input schema rendered as a form. Fill in the form and click **Execute Tool**. The result renders below, and structured content, embedded resources and images are handled natively. If your server uses the modern protocol era rather than the legacy one, the same screen also shows mirrored `Mcp-Param-*` headers, excluded tools and distinct `-32602` error panels.